**Q: New admin here. What do I list to turn off chart drawing and memory in Claude Desktop, and does that list stop plugins too?**

On a third-party deployment, add two entries to `disabledBuiltinTools`, the key that blocks built-in tools. Charts are drawn by `mcp__visualize__show_widget`, and `mcp__memory` is the memory used outside Code:

```json
{
  "disabledBuiltinTools": [
    { "tool": "mcp__visualize__show_widget" },
    { "tool": "mcp__memory" }
  ]
}
```

Don't count on this list to contain plugins. It does not stop all plugin code or hooks. When a hook makes a connector call, that call is stopped only in Code, one of the app's two parts alongside Claude.